If a Claude app's repository already relies on pytest, its eval can be a pytest suite, and if a command-line tool suits the stack better, a CLI works too. The guiding rule in the `claude-api` skill's `/claude-api build-eval` workflow is to match the codebase as it exists and avoid forcing a framework onto it. The piece taking these different forms is the runner, the code that runs the app on every input example. Its most common form is an ordinary Python script.